**Can I count the built-in blocklist as our egress filter?**

*I'm reviewing a Claude Managed Agents deployment. It's set to `unrestricted`, and the author says the platform filters outbound traffic anyway.*

The filtering is much narrower than that. In a Managed Agents (beta) cloud environment with `unrestricted` networking, sandbox code can send requests to any host on the internet apart from those on a general safety blocklist. The blocklist is not an allowlist. It sets no limit on which other sites the agent contacts, and none on what the agent does there.

For control over destinations, ask the author to use `limited` networking and name the permitted hosts in `allowed_hosts`. `unrestricted` is meant only for agents that must reach sites nobody can list in advance.